An in-house lawyer at a software company has a customer's data contract that already satisfies European privacy law clause by clause. She wonders whether it is safe to start redlining, or whether something outside her usual checklist could still sink it.

The dpa-review skill in the privacy-legal plugin of Anthropic's claude-for-legal GitHub repository tells Claude to settle one question before the term-by-term review of a Data Processing Agreement (DPA): does the data flowing through it include any federally regulated category? GDPR and state consumer-privacy law supply one floor. Federal sectoral law often supplies another that does not appear in a generic DPA playbook. A DPA that is GDPR-complete can still be GLBA-blind, HIPAA-blind or COPPA-blind, and the skill warns that a fintech, healthtech, edtech or kidtech counterparty will notice.

She starts the review with:

```
/privacy-legal:dpa-review customer-dpa.pdf
```